Looking up, listing or cancelling a run is handled by `get_run`, `list_runs` and `cancel_run`, while batches have `batch_status` and `batch_cancel`. The work itself comes from four other tools: `search` for web search, `fetch_content` for reading pages, and `run_web_automation` plus `run_web_automation_async` for automating websites. These tool names belong to TinyFish, a cloud browser plugin in the Claude marketplace.